The email-sequence skill in the Marketing plugin of Anthropic's knowledge-work-plugins repository includes suppression rules, which state when an email should not be sent. It names three cases: the recipient is already in another active sequence, has unsubscribed from marketing, or has contacted support in the last 48 hours. Suppression rules sit in the skill's Sequence Logic step with branching conditions, exit conditions and re-entry rules.